**Course name and finish date: where are they in an Academy enrollment?**

*I looked for a top-level `completed_at` and found nothing.*

The finish date is nested inside `status`. Here are the course, status and time fields of a completed Claude Academy enrollment, the Admin API's record of one member in one course:

```json
{
  "course_id": "acco_tk9do23ky8ac",
  "course_title": "Claude Code 101",
  "status": {
    "type": "completed",
    "completed_at": "2026-10-08T18:04:00Z"
  },
  "created_at": "2026-10-03T16:20:00Z",
  "updated_at": "2026-10-08T18:04:10.250000Z",
  "badge_issued_at": "2026-10-08T18:04:10Z"
}
```

`course_id` identifies the course and `course_title` gives its readable name. The three timestamps `created_at`, `updated_at` and `badge_issued_at` sit at the top level of the enrollment. These records are available to Claude Enterprise organizations, other than those with HIPAA readiness enabled, through an Enterprise Admin API key with the `read:academy` scope.